Short quiz questions come back fine for a pub trivia company, but requests for a whole season of question packs sometimes end with no reply. The Go service makes non-streaming calls with a large `MaxTokens`, and the developer is about to raise the request timeout again.

A bigger timeout leaves the underlying risk in place. Some networks might close connections that stay idle for a while, and a long non-streaming request can then fail or time out without any response from Anthropic. In the Anthropic Go SDK, the recommended approach for long Messages requests is `client.Messages.NewStreaming()` in place of `client.Messages.New()`.

Streaming also avoids the error `streaming is required for operations that may take longer than 10 minutes`. A started stream fails by default after 5 minutes without data, which `option.WithStreamIdleTimeout()` adjusts.